**Where Cowork sessions from different apps are captured**

A member of an organization might run one Claude Cowork session through Claude Desktop, another through Claude Mobile, and a third through Claude itself. An admin asking whether each of those sessions is captured for monitoring gets the same answer in every case. All three routes are covered, and the place where they are captured is the Compliance API.